Episode statistics quoted by a podcast host's Ruby assistant occasionally look wrong. To find out whether the analytics function or the answer is at fault, the developer needs to see exactly what the function handed back on each turn.

No hook on the Ruby SDK's beta tool runner returns tool results, yet they are within reach. By the time `runner.next_message` returns, the runner has executed the turn's tools and appended their output to the conversation as a user-role message. That message is the last entry in `runner.params[:messages]`.

```ruby
message = runner.next_message
tool_results = runner.params[:messages].last
puts tool_results[:content] if tool_results && tool_results[:role] == :user
```

The timing matters: Claude has not received these results yet. They leave with the next request, so the gap between two `next_message` calls is the moment to check them.